A wholesale sales director is about to let an agent quote prices to customers. How far from the price list should it be allowed to go on day one?

Curative's best practice is to start an agent with less authority than you think it can handle. The employer health insurer did this with Gwen, its provider-contracting agent on Claude. Gwen began with a human approval queue for any rate above its standard rate template. Curative loosened the limits in steps and for more deterministic decisions.

It then added a rate reviewer, a second agent running on Sonnet. When Gwen wants to exceed the template, it writes out why, and the reviewer decides whether the rate makes sense. The reviewer clears about two-thirds of requests, and CEO Fred Turner still approves what it doesn't clear. Turner said a second agent reviewing rates "worked better than just giving Gwen more authority."